**The scope of the extended thinking rules**

Extended thinking on the Claude API is governed by a dedicated set of rules, documented apart from the general thinking reference. The set spans five subjects: budgets, model support, interleaving, turn structure and caching. Model support is itself one of those subjects, so confirming that a given Claude model supports extended thinking is part of applying the rules correctly.